To learn whether a sampled LLM response finished naturally, hit a stop sequence, ran into the token limit or is asking for tools, an MCP server looks for `"endTurn"`, `"stopSequence"`, `"maxTokens"` or `"toolUse"` respectively. These four are only the standard values: a provider-specific string is also valid, and the value may be absent altogether. The place to find it is the optional `stopReason` field of `CreateMessageResult`, the `sampling/createMessage` result that Model Context Protocol version 2026-07-28 defines and marks as deprecated (SEP-2577).